Raúl keeps a log of every decision his operations team submits about messages Anthropic flagged. He is defining the log's columns and wants to know what comes back after a successful submission.

Respond to Review Case, a beta endpoint of the Claude API, returns a `BetaComplianceReviewCase` object, the record of the compliance review case. A sample 200 response with placeholder values shows the fields:

```json
{
  "id": "id",
  "created_at": "2019-12-27T18:11:19.117Z",
  "enforcement_action": {"type": "refusal"},
  "enforcement_actions": [{"type": "refusal"}],
  "organization_id": "organization_id",
  "policy_categories": ["cyber"],
  "status": {"type": "open"},
  "transcripts": [
    {"item_id": "item_id", "user_profile_id": "user_profile_id"}
  ],
  "type": "compliance_review_case",
  "updated_at": "2019-12-27T18:11:19.117Z",
  "workspace_id": "workspace_id"
}
```

In the sample, `status` and `enforcement_action` are objects with a `type`, while `enforcement_actions`, `policy_categories` and `transcripts` are arrays. Raúl won't need a column for message text, because the case lists messages by ID and doesn't include their content.